The board-minutes skill, found in the corporate-legal plugin of Anthropic's claude-for-legal repository, tells Claude to number exhibits in the order they appear in the minutes: Exhibit A, B, C. Its drafting notes also list the documents that commonly serve as exhibits. These are the management presentation, financial statements, valuation reports, legal opinions, waivers of notice and consents.